**Q: Does our Priority Tier commitment cover Claude Fable 5.2 traffic?**

Claude Fable 5.2 doesn't support Priority Tier. Claude Opus 4.8 does, so this changes when you swap `claude-opus-4-8` for `claude-fable-5-2` in Messages API requests. An organization that holds a Priority Tier commitment has to plan capacity separately for the workloads it moves to Fable 5.2.

Do that planning before you shift production traffic. Checking your rate limits for Claude Fable 5.2 is also a step in the migration, and it belongs before the cutover too. If your organization has no Priority Tier commitment, this difference between the two models leaves you nothing to replace.